**Q: Our company is on Claude Enterprise, and my message box has Chat and Cowork as two separate choices. Cowork isn't working for me on claude.ai or my phone. A friend on a Team plan uses it on the web. What's different?**

A message box with separate **Chat** and **Cowork** options is the legacy Claude interface, and there the two plans are treated differently. On Enterprise plans, an owner has to turn on **Cowork in the cloud** before anyone can use Claude Cowork on the web or mobile, so ask an owner of your organization whether that setting is on. On Team plans with the legacy interface, Cowork on the web and mobile is in beta.